Kenji has a habit of staging everything at once, and he worries that an unreviewed security fix could end up in his next commit. The Claude Security plugin for Claude Code guards against this. Its script `patch_artifacts.py`, which renders the patch files, fences the report directory with a `.gitignore` when the directory lacks one. The file contains:

```
*
```

With that file in place, a stray `git add` never sweeps a suggested patch into a commit. The patches remain suggestions that Kenji reviews and applies when he chooses. The script also refuses to write anywhere but a `patches/` directory inside a `CLAUDE-SECURITY-<timestamp>` report folder, so a mistaken path never gets an arbitrary directory fenced this way.